**Writing a prompt for my Claude Managed Agent and I want to name the folder holding the cloned GitHub code. What path is that?**

By default it is `/workspace/<repo-name>`. A `github_repository` session resource pointing at `https://github.com/owner/repo` is therefore cloned to `/workspace/repo`.

To put it elsewhere, set the optional `mount_path` field, which is the path where the repository will be cloned. A TypeScript entry for the `resources` array of `client.beta.sessions.create` looks like this:

```ts
{
  type: 'github_repository',
  url: 'https://github.com/owner/repo',
  authorization_token: process.env.GITHUB_TOKEN,
  mount_path: '/workspace/src',
}
```

With that entry, your prompt should refer to `/workspace/src`. The clone happens during session initialization, before the agent begins execution.